A small travel startup shipped an itinerary widget on the OpenAI Apps SDK. Customers now ask to see it in Claude, and the founder is weighing a rewrite from scratch.

The existing app can be moved to the MCP Apps SDK, which builds MCP Apps: interactive UI that an MCP server renders inside a Claude conversation. One route is to follow the MCP Apps migration reference by hand. The other is to let the MCP Apps skills do the migration in an AI coding agent that supports Agent Skills, such as Claude Code, by asking it to "Migrate from OpenAI Apps SDK" or "Convert my OpenAI App to an MCP App". After the move, one codebase can run in Claude and in other hosts that support MCP Apps, although each host has its own `ui.domain` format.